`org_cowork_enabled` and `org_cowork_disabled` are the Claude Compliance API activity types for Cowork itself being enabled or disabled in an organization. The Cowork Agent has its own pair, `org_cowork_agent_enabled` and `org_cowork_agent_disabled`. A fifth type, `org_cowork_otlp_settings_updated`, records an update to the organization's Cowork OpenTelemetry monitoring export settings. All of them are listed by `GET /v1/compliance/activities`.